**Short tasks, long tasks and advisor caching**

Consider two agents built on the Claude API. One handles brief tasks where the executor model asks the stronger advisor model for help once or twice per conversation. The other works through long coding jobs and is expected to consult it at least three times. Only the second meets the threshold of three or more expected calls, so only its conversations should enable `caching` on the beta advisor tool (`advisor_20260301`).